Priya, a developer, has just been assigned to a project built on Infrahub. She already does most of her coding with Claude Code, and she wonders whether there is an add-on made for the kind of work she is about to take on, so that she doesn't have to start from a blank setup.

There is one, and it shares the platform's name. Infrahub is a Claude Code plugin whose stated purpose is to support developing on top of Infrahub. That matches Priya's case exactly, since her assignment is development on Infrahub and her tool is Claude Code.

She can find it in the Claude plugin marketplace on claude.com, where the listing is at https://claude.com/marketplace/plugins/infrahub.